**Q: Our Claude API app streams replies, and users complain about waiting more than finance complains about the bill. Is prompt work on response length only a cost thing?**

It helps with both. Output tokens, the tokens Claude generates in its reply, are a latency lever as well as a cost lever. Streamed tokens are directly perceived latency: the user experiences the time they take to arrive.

In a latency-bound product like yours, output-token prompting (writing the prompt so that replies use fewer tokens) therefore moves up the priority list. Watch quality while you do it. A brevity cap works by shortening replies, which is a reply-quality tradeoff, so track the median reply-length change alongside the improvement and check the result on your eval.